An endpoint administrator at a retail chain is writing the device management profile for a Claude Desktop rollout. A colleague's checklist says the profile must name where inference runs, and she is about to add that line even though the teams use different gateways.

She can leave it out. Her rollout uses a bootstrap server, an HTTPS endpoint that authenticates each user and returns that user's configuration as JSON. In that setup the MDM profile has no need for `inferenceProvider`, because the bootstrap response provides it.

Her profile carries `bootstrapUrl`, plus `bootstrapOidc` if the company uses a separate identity provider. The developer who maintains the server then makes sure each response includes `inferenceProvider`: Claude Desktop does not inherit a server-settable key from MDM, and it treats one that the response omits as unset.